**I've always thought of Otter as the app that types out what people say on calls. Does the company see itself as anything more than that?**

It does. Richard Tasker, Director of Product Management at Otter, said in Anthropic's case study on the company that "Otter is no longer just a transcriber." He allowed that being a system of record for conversations is great, but said the product is "evolving into an assistant that helps you do your job better and get work done faster." Note his wording: he described an evolution under way. The case study sets this remark against a challenge it says organizations face worldwide, which is turning daily conversations into lasting institutional knowledge.